**Q: My colleague has never managed volunteers and is taking over the program. Will the materials Claude generated be too much for a beginner?**

According to Claude Academy's volunteer management use case, the documents Claude creates are detailed enough for staff who are new to volunteer management to implement. The onboarding guide walks through processes step by step, the communication templates include customization instructions, and the Excel tracking system uses clear labels and notes. One addition is worth considering for your colleague: a simple "How to Use This System" overview document. Its job is to orient staff by telling them which materials to use and when.